A .NET dashboard for a sailing club asks Claude about conditions through a weather tool. When the outside service is down, the developer wants Claude to receive a clear explanation, and he looks for a place in the loop to examine results before they go out.

The C# SDK's tool runner, the beta helper that executes Claude's tool calls, exposes no such hook. Error content is controlled from within the tool body by throwing `BetaToolError`. The runner turns that exception into a `tool_result` with `is_error: true`, carrying the content supplied. In the `Run` handler of a `BetaRunnableTool`:

```csharp
Run = async (toolUse, cancellationToken) =>
{
    try
    {
        return await CallExternalWeatherService(
            toolUse.Input["location"].GetString()!,
            cancellationToken
        );
    }
    catch (HttpRequestException ex)
    {
        throw new BetaToolError($"Weather service unavailable: {ex.Message}");
    }
},
```

The `catch` block is also the place to log the failure before Claude sees it.